The download link for a Claude data export expires 24 hours after it is created, and it may work only once, so the file should be downloaded right away. A user whose link has expired can get a new one by repeating the export process. One exception applies: when the link was emailed because the user's personal account closed, the export can't be repeated.